# How to find what is filling an Agent SDK session's context (TypeScript)

These steps use `getContextUsage()` from the TypeScript Agent SDK (`@anthropic-ai/claude-agent-sdk`) to move from one overall number to individual contributors.

**1. Read the overall level.** `totalTokens` gives the session's current context usage, and `percentage` gives it as a rounded share of `maxTokens`. Don't assume `maxTokens` equals the model's context window, because it is the lower auto-compaction window when one applies. Reading `rawMaxTokens` gives no second figure, since it carries the same value as `maxTokens`.

**2. Inspect tools, subagents and memory files.** `mcpTools` attributes tokens to individual MCP tools through entries with `name`, `serverName`, `tokens` and an optional `isLoaded`. `agents` does the same for subagents, with `agentType`, `source` and `tokens`. `memoryFiles` lists every loaded memory file with its `path`, `type` and token cost.

**3. Inspect the messages.** The `messageBreakdown` field is optional, so test for it. Its counters are `toolCallTokens`, `toolResultTokens`, `attachmentTokens`, `assistantMessageTokens`, `userMessageTokens`, `redirectedContextTokens` and `unattributedTokens`. Two arrays add detail: `toolCallsByType` has `name`, `callTokens` and `resultTokens`, and `attachmentsByType` has `name` and `tokens`.

```typescript
// q is the Query object that query() returned
const usage = await q.getContextUsage();

console.log(`${usage.totalTokens} / ${usage.maxTokens} (${usage.percentage}%)`);

for (const t of usage.mcpTools) console.log(t.serverName, t.name, t.tokens);
for (const a of usage.agents) console.log(a.agentType, a.source, a.tokens);
for (const f of usage.memoryFiles) console.log(f.path, f.type, f.tokens);

if (usage.messageBreakdown) {
  for (const c of usage.messageBreakdown.toolCallsByType) {
    console.log(c.name, c.callTokens, c.resultTokens);
  }
}
```